`members.update` and `members.remove`, found under `client.organization.workspaces` in the Anthropic Python SDK, change a workspace member's role and take a member out of a Claude Platform workspace. Both are Admin API calls that need Admin API credentials. Each takes the user ID as its positional argument and the workspace as the `workspace_id` keyword.

```python
client = anthropic.Anthropic()

member = client.organization.workspaces.members.update(
    "user_01WxYzAbCdEfGhJkMnPqRsTu",
    workspace_id="wrkspc_01JwQvzr7rXLA5AGx3HKfFUJ",
    workspace_role="workspace_admin",
)

removed_member = client.organization.workspaces.members.remove(
    "user_01WxYzAbCdEfGhJkMnPqRsTu",
    workspace_id="wrkspc_01JwQvzr7rXLA5AGx3HKfFUJ",
)
```